`client_ip` and `request_id_from_client` are two fields in the Claude apps gateway's `inference` audit events that can point to another program using a developer's gateway token. For `client_ip`, look for an address that is unusual for that developer. For `request_id_from_client`, look for `true`: the gateway generates the request ID for requests from Claude Code and Claude Desktop, so a client-supplied ID stands out. Both fields supplement the `user_agent` field, which a program can set to the same value that Claude Code sends.